# Design interview: preventing a double send of a refresh token

An interviewer and a candidate discuss Anthropic's full refresh sample for Linked billing, part of Claude Platform OAuth, which is a Beta Service and can change.

**Why is a duplicate send dangerous?**
Each refresh replaces the refresh token sent to `auth.claude.com`. If the old one arrives more than 30 seconds after that, the answer is `invalid_grant` and the connection ends: all tokens are revoked, the customer becomes **Unlinked**, and billing them is impossible until they link again.

**Is a quicker duplicate harmless?**
The connection survives it. The first repeat inside 30 seconds yields a fresh pair and revokes the pair the app never received. That doesn't apply if the token was under 30 seconds old when it was replaced; that case gets `invalid_grant`, as does every further repeat inside the window.

**Two threads pick the same customer. What stops them?**
A lock per customer, taken before the stored tokens are read and held until the new ones are stored. The sample's lock doesn't reach other replicas, so a shared one is the developer's job.

**The process crashes mid-request. What then?**
The stored tokens were marked `on_hold` (`onHold` in TypeScript, Java and PHP; `OnHold` in C# and Go) before the token left the process, so the crash can't lead to a second send.

**And if only saving fails?**
The sample retries the write to the secret store without refreshing again.

**Explain the deadlines.**
It allows 2 seconds to connect, 10 seconds for an answer, and a second request only within 4 seconds of the first. Four seconds leaves room inside the 30, and because it is shorter than the 10-second wait, a timed-out request is never repeated.